**Multi-node and GPU work on a cluster with Claude Science**

Running across several nodes, or reusing Slurm scripts you wrote yourself, requires letting Claude submit the job as you. That moves the job outside the sandbox, the restriction on files and sites that remote control connections normally apply. For large computations or GPU access in general on a Slurm cluster connected to Claude Science with remote control, the request to make is that Claude submit a Slurm job.